**One customer's Claude tokens showed up in a public log. Can I shut off our app's access for that person alone?**

Yes. Unlink that user's sign-in connection, which is the record linking your app to their Claude account in signing in with Claude (a Beta Service). Expect a short tail, because the three tokens stop at different times:

- **Refresh token:** stops working at once.
- **Access token:** stops working within a few minutes.
- **ID token:** remains valid until it expires, which is 10 minutes after it was issued.

A leaked access token or ID token can therefore still be good briefly after you act. The unlink is also permanent: the customer has to sign in and approve offline access to be linked again.